**Do I have to move a cache marker onto the newest message by hand every turn with the Claude API?**

No. Prompt caching on the Claude API has an automatic mode, which you turn on with a `cache_control` field at the top level of the request, next to `system` and `messages`, instead of attaching it to a content block:

```json
{
  "cache_control": {"type": "ephemeral"},
  "messages": [...]
}
```

A breakpoint marks the end of the prompt prefix that gets cached. With the top-level field set, the system puts that breakpoint on the last cacheable block and advances it as new turns are appended, so your code never repositions anything. Some models and platforms lack automatic caching and reject the field, so check availability for yours.